**Q: What do Claude Cowork and Claude Code do, and where do they sit among the AWS options?**

Anthropic's "Claude on AWS" page presents both under Claude Enterprise in AWS Marketplace, the apps option for employees that is billed through AWS Marketplace.

Claude Cowork is for delegating tasks. Anthropic says Claude does research, builds polished, on-brand deliverables, and shows its work, while the user reviews, edits, and decides what ships.

Claude Code is aimed at engineers. Anthropic says it helps them move faster on the work they already do, in any IDE (integrated development environment) or terminal, and that it supports refactors, debugging, test coverage, and legacy code.